**Q: With OpenShell in `auto` mode, which proposals go straight through, and what can I do when mine escalates?**

Proposals with none of the prover's four findings (`link_local_reach`, `l7_bypass_credentialed`, `credential_reach_expansion`, `capability_expansion`) auto-approve. NVIDIA OpenShell's policy advisor guide (v0.1.2) gives the example of L7 (application-layer) rules against hosts with no credential in scope, such as public-content fetches from CDNs, schema URLs and public API discovery. If a proposal escalates, check first whether the host really needs a credentialed binary. The guide says a public-content GET often doesn't, so switching to a different host or removing the credential dependency clears the finding. Credentialed mutations are supposed to escalate: propose the narrow rule and wait for review.